**I hit my Claude limit and wasn't offered the holiday reset. I do have usage credits turned on. Did I miss out?**

Not necessarily. With usage credits turned on, Claude may not offer you the Holiday 2026 promotion's one-time limit reset at the moment you reach a limit. You can still use it by opening **Settings > Usage**, which is where the reset is found on web, desktop and mobile. The reset is only for plans that started, and seats that were added, before December 21, 2026 at 10am PT. It expires if you haven't used it by December 24, 2026 at 11:59pm PT.